**Activation failed after a clean registration. Which fields should I recheck?** *We registered an S3 bucket for Enterprise Frontier Safeguards with values copied from an old template.*

Compare `region` with the bucket's real location first. In customer-owned storage for Enterprise Frontier Safeguards (in beta), activating the bucket fails if it isn't in the region you gave. That value sits in `provider_config`, the object that identifies the bucket on your External Storage (Anthropic's record of it). For Amazon S3, these rules apply:

- `region` is the AWS region the bucket is in, and it must be one that Anthropic supports.
- `account_id` is the 12-digit ID of the AWS account that owns the bucket.
- `type` is `aws`.

```json
{
  "type": "aws",
  "account_id": "111122223333",
  "bucket_name": "acme-claude-retention",
  "region": "us-east-1"
}
```